**One outcome for every kind of hook failure**

You can make a hook timeout and any other hook failure, such as a missing script, lead to the same result. The choice applies to `command` and `http` `PreToolUse` hooks on calls from Claude's JavaScript in Code Mode, an experimental Claude Code feature, on v2.1.329 or later. To have the call refused in both situations, set:

```json
"onFailure": "block"
```

To have it reach permission checks in both situations instead, set:

```json
"onFailure": "continue"
```